A data analyst who writes the occasional cleanup script asks his terminal coding assistant to work through a folder of files. Midway through, the screen stops changing and nothing seems to be happening.

The troubleshooting guide in Anthropic's anthropics/claude-code-monitoring-guide repository addresses this under "Commands Hanging or Freezing", the case where Claude Code becomes unresponsive during operations. The first step is to press `Ctrl+C`, which cancels the current operation. If Claude Code is still unresponsive after that, the second step is to close the terminal and restart.

He tries the keystroke first and closes the terminal only if it has no effect. The guide treats this separately from Claude Code hanging right after telemetry is enabled, for which it suggests a clean installation and clearing the cache and config.